**Vector DB setup asks for a metric: dot, cosine or Euclidean. Using `voyage-4` embeddings for Claude RAG. Does the choice change my results?**

All three work, and the order of results stays the same. Voyage AI embeddings are normalized to length 1, which has two consequences. Cosine similarity is equivalent to dot-product similarity, and cosine similarity and Euclidean distance produce identical rankings. The practical difference is speed: dot product can be computed more quickly than cosine, so it is a sensible selection. A nearest-neighbor lookup in Python with NumPy and the `voyageai` package needs only this:

```python
import numpy as np
import voyageai

vo = voyageai.Client()
docs = ["Rivers provide water.", "Plants produce oxygen."]
doc_embds = vo.embed(docs, model="voyage-4", input_type="document").embeddings
query_embd = vo.embed(["What do plants make?"], model="voyage-4", input_type="query").embeddings[0]
print(docs[np.argmax(np.dot(doc_embds, query_embd))])
```